**Decision guide: setting the model for a Claude Managed Agents agent**

Of the fields in a Claude Managed Agents agent configuration, two are required: `name` and `model`. The rest (`system`, `tools`, `mcp_servers`, `skills`, `multiagent`, `description`, `metadata`) are optional. The `model` field accepts any Claude 4.5-family or later model.

**Are the defaults enough?** Use the string form, such as `"claude-opus-5-5"`. The response stores the model as an object with defaults filled in, namely `speed: standard` and the model's default `effort`.

**Is fast mode wanted?** Use the object form with `speed` set to `"fast"`. Only Opus 5.5, Opus 5 and Opus 4.8 support it.

**Should effort be set explicitly?** The values are `low`, `medium`, `high`, `xhigh` and `max`.

```json
{"id":"claude-opus-5-5","speed":"fast","effort":"high"}
```

**Should model inference be pinned to a location?** Set `inference_geo` to `"us"` or `"global"`; when it is unset, the workspace's default geo applies. The setting works on Claude 4.6 and later models, and older ones return a 400. The `"us"` value is priced at 1.1×. The workspace's `allowed_inference_geos` must allow the value, and in a multiagent roster all pins must match or all be unset. Data storage and the sandbox stay where they are.

**Is the change for one session only?** A session can take `agent` as a string (latest version), as a pinned `{"type":"agent","id":…,"version":N}` object, or with overrides:

```json
{"type":"agent_with_overrides","id":"agent_…",
 "model":{"id":"claude-opus-5-5","inference_geo":"us"}}
```

Overrides may cover `model`, `system`, `tools`, `mcp_servers` or `skills`. Each field passed replaces the agent's field in full, and neither the agent nor its version changes.